Wei, an infrastructure administrator, sees a Claude Code session lingering on one host while it waits for a user to answer a permission prompt. He wonders whether the host has tried to let go of it, and since when.

The Claude Code self-hosted runner, the process that executes cloud sessions in a self-hosted environment (public beta on Team and Enterprise plans), reports this in two Prometheus series at `GET /metrics`. Both require Claude Code v2.1.341 or later.

`claude_code_self_hosted_runner_release_calls_total{outcome}` counts the runner's calls to release a session, by an outcome of `released`, `declined`, or `failed`.

`claude_code_self_hosted_runner_session_release_refused_seconds{session_id,client_platform}` applies to a session waiting at a permission prompt. It gives the seconds since the runner's first declined or failed call to release that session.

Wei watches the counter for rising `declined` or `failed` outcomes, then uses the `session_id` label on the second series to find the session involved.